**Q: Upgrading only the executor to Claude Fable 5.2 and leaving the advisor on Claude Fable 5.1. Fine?**

A: That pairing returns a 400 `invalid_request_error`. With the advisor tool, which is in beta, the model giving advice (the advisor) must be at least as capable as the model doing the work (the executor). A Claude Fable 5.2 executor accepts only Claude Fable 5.2 or Claude Mythos 5.2 in that role, a breaking change from Claude Fable 5.1. Set `model` in the advisor tool definition to `claude-fable-5-2` or `claude-mythos-5-2` in the same change as the executor. Do it in new conversations, because changing the advisor's `model` edits `tools`, and earlier thinking blocks sent back afterward fail the prefix check with a 400 error unless you use the beta `"drop_block"` setting.